One database column named `memory_id` holds everything that a genealogy app records about its research agent's saved notes. Some values refer to a whole collection, some to a single note, and some to an old state of a note, so joins keep matching the wrong rows.

The prefixes in Claude Managed Agents memory stores (public beta) show how to split the column, because each prefix marks an object type with its own scope:

| Prefix | Object | Scope |
| --- | --- | --- |
| `memstore_` | Memory store | Workspace |
| `mem_` | Memory | One store |
| `memver_` | Memory version | One memory |

A memory store is a collection of small text documents that persists across sessions. A memory is one text file in it, addressed by `path`. A memory version is an immutable snapshot made by each mutation. The `memstore_...` value is the one that goes into `memory_store_id` when a store is attached to a session.